**Is there a flat per-image fee on the Claude API, or how is the price figured? My manager wants dollar amounts.**

The estimate comes from tokens: take the image's visual-token count (its number of 28×28-pixel patches) and multiply by the model's per-token input price. A 1000x1000 px image is 1,296 tokens. On Claude Haiku 4.5, a standard-tier model at $1 USD per million input tokens, 1,000 such images come to about $1.30 USD. Claude Opus 5.6, a high-resolution model at $4 USD per million input tokens, brings the same set to about $5.18 USD. Larger files cost more on that model: 1,000 images at 3840x2160 px, downsized to 4,784 tokens each, run about $19.14 USD.